**Worked example: a year of charges on a self-serve Claude Enterprise plan**

A company starts an annual self-serve Claude Enterprise plan on January 1 with 50 seats, using the current single Enterprise seat.

**January 1: the seat charge.** Seat pricing is quoted per user per month but billed annually, and a sales-assisted usage-based plan would have the same seat pricing. The company is charged upfront for the 50 seats on the plan at the start of its annual billing cycle. All 50 people now have access to Claude on web, desktop and mobile, plus Claude Code and Cowork.

**Paying for usage.** The seat charge covered no usage. Tokens are billed separately at standard API rates, with per-model prices listed on the API pricing page. Because the plan is self-serve, the company buys usage in advance as credits. The balance falls as people work in Claude and Claude Code, and every team member draws from one pool shared across the organization.

**April 1: ten new hires.** The company adds 10 seats. The charge does not wait for renewal: a prorated amount covering the remaining months of the year is charged immediately.

**June: the credits reach zero.** Usage stops even though all 60 seats are paid for. It stays stopped until an Owner, the Primary Owner, or someone in a custom role with the Billing permission set to "Can manage" purchases more credits.

**September: five people leave.** The company cannot drop to 55 seats, because self-serve Enterprise plans do not allow seats to be removed mid-term.